A ski club volunteer putting together a season handout cannot decide on lettering for the titles and the paragraphs, and wants the two to look related. Arctic Frost, a winter-inspired theme in the theme-factory skill of Anthropic's anthropics/skills repository on GitHub, settles this with two typography entries:

```
- **Headers**: DejaVu Sans Bold
- **Body Text**: DejaVu Sans
```

Headers, the titles above blocks of content, are set in DejaVu Sans Bold. Body text, the running paragraphs, is set in DejaVu Sans. Both entries carry the DejaVu Sans name, and the header font is the bold one. To apply the theme's typography, the volunteer sets each title in DejaVu Sans Bold and the paragraphs beneath it in DejaVu Sans.